The chat window of a smart-home setup assistant shows whatever its Go backend forwards. The backend loops over each Claude API response, renders the block types that it knows, and dumps any other block as raw text. After the team turns on the compaction beta (`compact-2026-01-12`), that fallback would also dump the compaction block.

A compaction block, `anthropic.BetaCompactionBlock` in the Anthropic Go SDK, carries a summary, and that summary can hold secrets. It should be neither shown on screen nor written to a log. Code that needs to know that a compaction block arrived can test for the type and drop the value with the blank identifier:

```go
for _, block := range resp.Content {
    if _, ok := block.AsAny().(anthropic.BetaCompactionBlock); ok {
        fmt.Println("compaction block")
    }
}
```

Only the fixed string is printed. The assistant's renderer needs this case ahead of its dump-everything fallback.